A quality assurance tester wanted to know whether someone starting a release by hand could ship the Claude Agent SDK for Python without any checks. The manual release, started from **Actions → Publish to PyPI** with a chosen version number, has its own gate.

Before any publishing, the workflow runs the full test suite on Python 3.10–3.13, along with lint checks. Only on success does it call `build-and-publish.yml`, the reusable workflow shared with the automatic release.

That second workflow checks the version first. It then builds, publishes, pushes, tags, and creates a GitHub Release. The tester could record the order as tests and lint, then the version check, then the build and publishing steps.